Freedom Forever's agent framework benchmark was a formal test that the solar installer built around its hardest problem, automating permit submissions on third-party websites. The team created eight internal mock sites that replicated real-world challenges: simple single-page forms, multi-step workflows, blocking interfaces such as cookie consent and pop-ups, iframes, and shadow DOM elements. Each site was run five times. What a framework submitted was compared against expected results, and video recordings were used to verify accuracy. The company went on to choose Claude Agent SDK.